The sandbox in Claude Managed Agents on Amazon Bedrock (beta) is where an agent's built-in tools, known as its agent toolset, execute. It can sit in your own AWS account or on your own machine, and the choice is made separately for each session. When the AWS account is chosen, Amazon Bedrock AgentCore Runtime runs the tools and provides every session with a container of its own.